# Reference card: beta headers on Models calls in C#, Go and Java

For Claude API version `2026-10-21`, an `anthropic-beta` header on a model list or lookup is sent through the SDK's beta Models namespace. The non-beta methods no longer accept `Betas` (C# and Go) or `.addBeta()` (Java). Python, TypeScript and Ruby use `client.beta.models`, and PHP uses `$client->beta->models`. The three languages below also change the parameter types they use.

| | Entry point | Lost from the non-beta types | Beta parameter types |
|---|---|---|---|
| C# | `client.Beta.Models` | `Betas` on `ModelRetrieveParams`, `ModelListParams` in `Anthropic.Models.Models` | Same names in `Anthropic.Models.Beta.Models` |
| Go | `client.Beta.Models` | `Betas` on `ModelGetParams`, `ModelListParams` | `anthropic.BetaModelListParams` for listing |
| Java | `client.beta().models()` | `betas()` on `ModelRetrieveParams`, `ModelListParams` in `com.anthropic.models.models`; `betas` and `addBeta` on their builders | Same names in `com.anthropic.models.beta.models` |

**C#**

```csharp
using Anthropic.Models.Beta.Models;

var page = await client.Beta.Models.List(new ModelListParams { Betas = [beta] });
```

**Go**

```go
page, err := client.Beta.Models.List(ctx, anthropic.BetaModelListParams{
	Betas: []anthropic.AnthropicBeta{beta},
})
```

**Java**

```java
import com.anthropic.models.beta.models.ModelListPage;
import com.anthropic.models.beta.models.ModelListParams;

ModelListPage page = client.beta().models().list(ModelListParams.builder()
    .addBeta(beta)
    .build());
```

In C# and Java the class names in the call stay as they were, so the edit is the `using` or `import` line plus the entry point. Go needs two edits inside the call: the service and the params type.

**Return type.** The beta methods return `BetaModelInfo`, while the non-beta methods return `ModelInfo`. Variables and function signatures downstream of a moved call need the new type.